**Service locator pattern in the Zoom Video SDK for Web**

"Singleton Hierarchy: Navigation Guide" is a document in the video-sdk web skill of the Zoom plugin for Claude, found under `partner-built/zoom-plugin` in the GitHub repository anthropics/knowledge-work-plugins. It states that the Zoom Video SDK for Web uses a service locator pattern, meaning a tree of objects in which a developer navigates from the root `ZoomVideo` module to specific features. The guide sums up the approach in one line: "You don't construct objects; you traverse to them."

```js
const client = ZoomVideo.createClient();
const stream = client.getMediaStream();
stream.startVideo();
```